Everything a theatre company's season-scheduling agent needs is already in the session's files, so the developer wants the lead agent working with those and never browsing the web. She looked for that switch in the block where its helpers are listed and found none.

In Claude Managed Agents (beta), a coordinator (the agent that delegates) declares its own tools in `tools`, separately from `multiagent`. This Python call gives it the agent toolset with an `auto` permission policy and both web tools turned off:

```python
scheduler = client.beta.agents.create(
    name="Season scheduler",
    model="claude-opus-5-6",
    system="You build the season schedule. Delegate venue checks to the venue agent.",
    tools=[{"type": "agent_toolset_20260401",
            "default_config": {"permission_policy": {"type": "auto"}},
            "configs": [{"name": n, "enabled": False} for n in ("web_fetch", "web_search")]}],
    multiagent={"type": "multiagent_20261001",
                "subagents": {"type": "enabled", "predefined_agents": [venue_agent.id]},
                "workflows": {"type": "disabled"}},
)
```

`default_config` sets the policy, and `configs` names individual tools. The rostered venue agent takes its tools from its own config.